**Creating a LlamaIndex object that sends images to Claude**

To ask Claude about pictures from a LlamaIndex application in Python, a developer first needs a multi-modal LLM object, meaning one that accepts both a text prompt and images. Two lines produce it in the March 2024 Claude Cookbook LlamaIndex multi-modal example, with `max_tokens` set to 300:

```python
from llama_index.multi_modal_llms.anthropic import AnthropicMultiModal
anthropic_mm_llm = AnthropicMultiModal(max_tokens=300)
```

The class that fills this role is `AnthropicMultiModal`, and it lives under `llama_index.multi_modal_llms.anthropic`.